Domain-restricted sharing is a Google Cloud policy that allows IAM grants only to members of your organization. It matters for Claude Platform's Verification Portal because linking a Google Cloud project involves granting a role to Anthropic's verifier service account, and the policy can block that grant with the error “do not belong to a permitted customer”. Once your organization admins change the policy, allow as long as 15 minutes for the change to apply.